**Branching on `stop_reason` in an agent loop**

*Code review question. A colleague's loop handles "`pause_turn` with client tool calls outstanding" as a special case. Can that branch ever fire?*

It can't. Whenever a Claude API response leaves a client `tool_use` block waiting, meaning a call that your own code has to execute, its `stop_reason` is `tool_use`. It is never `pause_turn`, even if the same response also holds a `server_tool_use` block, such as a `web_fetch` call, that Anthropic's side hasn't run yet.

To continue from `tool_use`, run your tools, send the response back as an `assistant` message, and add a new user message holding the client `tool_result` blocks, one per `tool_use` block and nothing more. The special case can be deleted.